**SEP-2207 and the `refresh_token` grant type**

SEP-2207, "OIDC-Flavored Refresh Token Guidance," is a Final proposal for the Model Context Protocol (MCP), created 2026-02-04. Its rationale explains why a client's grant types matter when an Authorization Server decides whether to issue a refresh token. OAuth 2.1 requires clients to register the grant types they support. When a client does not support the `refresh_token` grant, one of two things is true of it: it cannot store refresh tokens securely, or it has no mechanism to use them.